Kwame, who maintains a small web service, wants a nightly script that asks an agent to scan the codebase and print a summary. He has started designing storage for conversation IDs and wonders how much bookkeeping the job needs.

For this job he needs none. In the Claude Agent SDK, session management matters only when several prompts should share context. A task with one prompt and no follow-up is covered by a single `query()` call. In TypeScript:

```typescript
import { query } from "@anthropic-ai/claude-agent-sdk";

for await (const message of query({
  prompt: "Analyze the auth module",
  options: { allowedTools: ["Read", "Glob", "Grep"] }
})) {
  if (message.type === "result" && message.subtype === "success") {
    console.log(message.result);
  }
}
```

If Kwame later adds a second prompt that should build on the first, that is the point at which he starts managing sessions.